**Specific order query tools in the Commerce Layer Metrics MCP server**

The Commerce Layer Metrics MCP server, a Claude marketplace plugin built around the Commerce Layer Metrics API, includes tools for specific order queries in addition to general ones such as `orders-search` and `orders-stats`. The specific order tools are:

- `latest-archived-orders`
- `latest-placed-orders-from-customers-with-specific-email-domains`
- `orders-associated-with-a-specific-promotion`
- `orders-by-bundle`
- `orders-by-currency`
- `orders-by-day`